**Does the earnings-analysis skill have any review step before a report goes out, or does Claude just write it and finish?**

There is a review step. Step 15 of the earnings-analysis skill in Anthropic's anthropics/financial-services repository is a quality checklist that is to be verified before publishing. It is organized into five areas: Content, Formatting, Accuracy, Citations and Timeliness. Of the five, Citations is the one explicitly marked mandatory. The checklist opens Phase 5, Quality Check & Delivery, which is budgeted at 30 minutes in total, and it comes directly before Step 16, where the report is delivered to the user.